Hana's MCP tool for a photo studio works through a hundred steps, and she wants it to show how far along it is while it runs.

MCP progress notifications do this, as described in the `build-mcp-server` skill of the `mcp-server-dev` plugin (anthropics/claude-plugins-official). The client sends a `progressToken` in the request's `_meta`, and the server emits notifications against that token. If no token arrives, the server silently skips them, which explains the check in the TypeScript handler:

```typescript
async (args, extra) => {
  const token = extra._meta?.progressToken;
  for (let i = 0; i < 100; i++) {
    if (token !== undefined) {
      await extra.sendNotification({
        method: "notifications/progress",
        params: { progressToken: token, progress: i, total: 100, message: `Step ${i}` },
      });
    }
    await doStep(i);
  }
  return { content: [{ type: "text", text: "Done" }] };
}
```

Inside a Python loop, Hana would make one call per step:

```python
await ctx.report_progress(progress=i, total=100, message=f"Step {i}")
```